**Q: How do we decide who runs the parent console when we enroll in Claude centralized management? We have several organizations with different admins.**

Enrollment (in beta on Enterprise plans) is an approval flow at admin.claude.com, and it can't be undone. The person who starts setup proposes parent organization admins from the organizations they administer, and starting counts as approval for those organizations.

Eligible admins of the remaining child organizations (Primary Owners of Claude Enterprise or Team organizations, Admins of Console organizations) then review the proposal. They can nominate admins from their own organizations and approve. The last approval enrolls the parent.

Everyone proposed who's still eligible at completion becomes a parent organization owner, not merely an admin. Owners can add admins afterward on the Admin roles page.